Agents locate the right tool faster when a Model Context Protocol (MCP) server names its tools clearly and descriptively. Names such as `github_list_repos` and `github_create_issue` show the two habits involved: a prefix used consistently across the tools, and wording oriented around an action. This naming advice appears under the heading "Tool Naming and Discoverability" in the mcp-builder skill, which Anthropic publishes in its anthropics/skills GitHub repository.